At a hackathon table, Kwame has his freshly flashed desk pet in one hand and the Claude desktop app open in developer mode. He clicks to connect, and his stick is missing from the list of devices.

The README of Anthropic's claude-desktop-buddy repository gives two fixes for when discovery in the Hardware Buddy window isn't finding the stick. The first is to make sure the stick is awake, which any button press accomplishes. Its screen powers off automatically after 30 seconds of no interaction, and a button press wakes it. The second is to open the stick's settings menu and check that bluetooth is on. Holding A, the front button, opens the menu.

With both checked, Kwame returns to **Developer → Open Hardware Buddy…**, clicks **Connect**, and looks for his device in the list again.